**From a paused MCP task back to `working`**

When an MCP (Model Context Protocol) server lacks information for a running Task, it marks the task `input_required`, and it may stop work at that point. The client notices the status through `tasks/get`, then asks `tasks/result` and receives an `InputRequests` object describing what is missing. Answers travel back in a `tasks/input_response` call that carries an `InputResponses` object together with the `Task` metadata field. Processing then continues and the status returns to `working`. This six-step sequence is the persistent tool workflow of SEP-2322 (2026-02-03), a finalized proposal retained as a historical record, with the current specification authoritative for later changes.